**Is Claude's fast mode a separate service with different data retention eligibility? I figured the extra speed meant a different endpoint.**

The endpoint is the same. Fast mode uses the regular Messages API endpoint with faster inference, and on the Claude API you opt in by adding `speed: "fast"` to a `/v1/messages` request.

Fast mode is eligible for zero data retention (ZDR). Because the endpoint is shared, ZDR applies regardless of the speed setting, so moving a request between standard and fast speed does not change whether ZDR applies. One condition is attached to the eligibility: restrictions apply to Covered Models, so check whether your model is one of them.